**Q: I've got my JWT and the Zoom Meeting SDK is initialized on Linux. Where does the token go?**

It goes into an `AuthContext`. The "Transcription Bot (Linux)" guide in the partner-built Zoom plugin for Claude authenticates the SDK like this:

```cpp
AuthContext auth_ctx;
auth_ctx.jwt_token = jwt_token_from_step1;

IAuthService* auth_service;
CreateAuthService(&auth_service);
auth_service->SetEvent(new MyAuthDelegate());
auth_service->SDKAuth(auth_ctx);
```

After setting `jwt_token`, the code creates an `IAuthService` with `CreateAuthService(&auth_service)`. It then registers a delegate with `SetEvent`; `MyAuthDelegate` is the guide's class derived from `IAuthServiceEvent`, and it receives the outcome in its `onAuthenticationReturn` callback. The last line, `SDKAuth(auth_ctx)`, makes the authentication call. Here `jwt_token_from_step1` is the JWT token generated earlier from the app's client ID and client secret.